An organization that already has a React design system is best served, according to Anthropic, by using Claude Code to create its design system. Where the system is instead a brand one, with fonts, colors, and brand guidelines, the better fit is to create it in any conversation with Claude. Both routes produce a design system for use in Claude Design.